**Credential names in the Zoom plugin's Scribe skill**

The Scribe skill is part of the partner-built Zoom plugin for Claude, kept in the anthropics/knowledge-work-plugins repository on GitHub. Its reference file `versioning-and-drift.md` records that the current Zoom docs are inconsistent about what they call credentials. Zoom's AI Services auth page speaks of an `API key` and an `API secret`. The Build-platform credentials page uses `SDK key` and `SDK secret`. The quickstart code uses a third pair of names:

```
ZOOM_API_KEY
ZOOM_API_SECRET
```

Scribe itself is Zoom's file/storage transcription service and sits under `AI Services`.